**Choosing a thinking mode on Claude Platform**

Thinking is the Claude Platform feature in which Claude works through a problem in thinking blocks before it writes its answer. The first decision is who controls the amount of reasoning.

- **Let Claude decide.** In adaptive thinking, Claude judges for each request whether to think at all and how much.
- **Set the amount yourself.** Extended thinking is the manual mode. You supply a fixed thinking token budget, `budget_tokens`, on each request.
- **Skip it.** Turning off thinking gives an answer with no up-front thinking, but only some models allow this.

A second decision arises when Claude uses tools. Interleaved thinking means that Claude thinks between tool calls, considering each result before it acts. Two related features give an interface something to display. Progress updates are short notes written between tool calls, and they come back as text while the reasoning itself stays hidden. Thinking titles are short status lines, streamed during thinking, that say what Claude is working on.

Multi-turn conversations add a condition. Under preserved thinking, Claude uses a thinking block from an earlier turn only when two things hold: the current model can read the block, and nothing before it has changed. "Nothing before it" covers the system prompt, the tools and the earlier messages.

Do not confuse `budget_tokens` with a task budget. A task budget tells Claude how many tokens it has for a full agentic loop, so that it can plan and finish before the tokens run out. The `budget_tokens` value concerns thinking on one request.